Effort, the main control for how much Claude Sonnet 5.5 thinks, decides whether image tools pay off on technical drawings but not whether they pay off on charts. Image tools here means giving the model a way to crop, zoom, or run code on an image. With a drawing, the benefit starts at `high` and is largest at `xhigh` and `max`. With a chart, the same tools improve accuracy at whichever effort level the request uses.